To make an action fire on its own at a set moment in Claude Code's lifecycle, such as each time a file has been edited, a plugin author uses a hook. The action is not limited to shell commands. It may also be an HTTP request, a call to an MCP tool, a prompt sent to a model, or a subagent. In a Claude Code plugin, the definitions are saved at the plugin root in the file `hooks/hooks.json`.